**Where to find Claude for Financial Advisors**

Claude for Financial Advisors is listed in Cowork's plugin browser, which is where Anthropic directs people who want to find it. It is a plugin that combines advisor skills, such as meeting prep and portfolio rebalance reviews, with new connectors to portfolio platforms, planning tools and CRMs (customer relationship management systems), including BlackRock, Addepar and Wealthbox.